A conference app's concierge needs just two calendar actions. Searching happens in almost every chat, so its description should reach Claude immediately, while listing is occasional and can wait until it is needed.

The MCP connector (beta), which connects the Messages API to remote Model Context Protocol servers, lets an allowlist carry per-tool settings in the same `mcp_toolset`:

```json
{
  "type": "mcp_toolset",
  "mcp_server_name": "google-calendar-mcp",
  "default_config": {"enabled": false, "defer_loading": true},
  "configs": {
    "search_events": {"enabled": true, "defer_loading": false},
    "list_events": {"enabled": true}
  }
}
```

`search_events` overrides both defaults, so it is enabled without deferred loading. `list_events` overrides only `enabled` and inherits `defer_loading: true` from `default_config`. That setting keeps its description from being sent to the model initially and is used with the tool search tool. Every other tool on the server is disabled.